Swapping 300 ranges for 300 others on a Claude organization's IP allowlist amounts to 600 changes, since every addition and every removal counts once. That takes more than one write through the Admin API (beta). Build each write on the previous response, put additions before the removals they replace, and keep your own address throughout, because each list saved along the way takes effect. A full list needs space first: drop ranges that nothing uses, or merge several into a broader range. The cap behind all this is 450 changes per request, enforced by 400 `ip_allowlist_too_many_changes`.